**Can a hook force Claude Code to keep going when Claude thinks it's finished? I'd like the same for subagents and tasks.**

Yes, by exiting with code 2 on the right event. A `Stop` hook that exits 2 prevents Claude from stopping, and the conversation continues. `SubagentStop` does the same for a subagent. On `TeammateIdle`, exit 2 keeps the teammate working rather than going idle. For tasks, `TaskCompleted` with exit 2 prevents the task from being marked as completed, while `TaskCreated` with exit 2 rolls back the task's creation.

The `onFailure` setting has no effect on `Stop`, `SubagentStop`, `TaskCompleted`, and `TeammateIdle` hooks, because Claude can't repair a hook that won't run.